Dispatchers at a towing company read job summaries written by Claude Fable 5.2 on Microsoft Foundry (hosted on Anthropic). To shorten the wait, a developer searched the request builder for a place to add a "go faster" parameter, following an example written for the Claude API.

On Microsoft Foundry, fast mode is chosen by the deployment and not by a request parameter. This holds whether Foundry is hosted on Azure or hosted on Anthropic. Fast mode has its own model IDs there, ending in `-fast`. For this app the developer sends Messages API requests to a deployment of `claude-fable-5-2-fast` and leaves `speed` out. The result is the same model with up to 2.5x higher output tokens per second at premium pricing. To fall back to standard speed after a rate limit error, the app retries on a deployment of the standard model.